Whenever a customer upgrades their plan, an invoicing assistant on `claude-fable-5-2` edits its `system` prompt and `tools` list in the middle of the chat. Those chats then fail on the Claude API with a 400 saying a `thinking` block "is bound to a different conversation", because content ahead of the block changed and it failed the preserved-thinking prefix check.

The durable repair is an append-only integration, which adds to the end of a conversation and leaves earlier content alone. It takes three steps:

1. Locate the change. The error can name it.
2. Stop making it, and send the plan upgrade as an update at the end of the conversation. Otherwise new conversations can fail as well.
3. For each running conversation, keep sending the `system` and `tools` from its last successful request.

Already-saved chats still hold the change after the fix.